The `/claude-api latency-optimize` workflow shortens the wait in a Claude application within four restrictions that the developer sets. They are whether cost per task can go up, how much quality can drop, which latency metric matters most, and which percentile of requests to optimize. The workflow asks about them once, as multiple choice, after it reports its first findings. It leaves out any question that the request already answers or that the code settles beyond doubt, and it never relaxes a limit on its own.